**Two requests for the Owner after tunnel setup**

Closing out setup of a Claude Enterprise MCP tunnel takes two actions from an Owner in claude.ai, repeated once per setup token. One is a comparison: the fingerprints of the certificate authorities (CAs) that the installs use are checked against **Certificates** on the tunnel's page. It is required because a CA added with a setup token survives that token's revocation. The other action comes first and is the revocation itself, which the Owner performs on the tunnel's page under **Setup tokens** if the token is still active.